A bike shop manager has his customer database, payment processor and online store linked to Claude. One login has expired, and he wonders whether his weekly growth check will be slow or fail outright.

The growth-pulse skill in Anthropic's Small Business plugin addresses both worries. Connectors are the links to outside tools such as HubSpot or Shopify. The skill tells Claude to dispatch all connector calls in parallel, in a single batch, and to consult `reference/data_sources.md` for the mapping of each metric to its tool. The stated reason is that serial pulls turn the check into "a wait nobody sits through twice."

For the expired login, the instruction is to record any data source that errors or is missing and move on. Growth-pulse is designed "to say something useful on one connector and something excellent on six," so the manager's remaining tools are enough to build a report.